`runner.close()` belongs right before `break` when you leave a Python SDK tool runner (beta) loop on the Claude API to keep a tool function from running. Leaving the loop stops the function, but the call stays pending, which is why the runner has to be closed first.

```python
# inside the tool runner loop, after deciding to deny the call
runner.close()
break
```

Calling `runner.append_messages(message, tool_results)` does not have this effect, since the function still runs afterwards.